**Q: Zoom Mail calls go to `https://api.zoom.us/v2`, right? And where's the machine-readable spec?**

That's right. The Mail reference file (`references/mail.md`) in the Zoom plugin, a partner-built Claude plugin in Anthropic's knowledge-work-plugins repository, gives `https://api.zoom.us/v2` as the base URL of the Zoom Mail API. Endpoint paths are appended to it, so listing a mailbox's emails looks like this:

```
GET https://api.zoom.us/v2/emails/mailboxes/{email}/messages
```

For the machine-readable specification, the same file names this OpenAPI JSON document as canonical: `https://developers.zoom.us/api-hub/mail/methods/endpoints.json`. The plugin's endpoint tables mirror that Zoom API Hub document. Authentication details are covered separately, in a linked file called `authentication.md`.